**Q: Our AWS `credential_process` ran for a user who swears they typed a task in Claude Desktop but never hit send. How is that possible?**

The user's account fits a change in Claude Desktop v19.56994.1, released December 22, 2026. In third-party (3P) deployments, tasks were changed so that Claude Code can start while a person is still typing, as it does in the Code tab.

Because of that early start, three things can run even if nothing is sent: plugin hooks, an AWS profile's `credential_process`, and the `otlpHeadersHelper` script. A run of any of them therefore doesn't show that a message was submitted.